**High `effort` is no guarantee of thinking on every turn**

A high `effort` level in the Claude API raises Claude's readiness to think, but it does not force thinking onto each request. The exception appears in a tool-use loop, the cycle where Claude calls a tool and the application sends the result back. On effort-supporting models such as Claude Sonnet 5.5, a follow-up request whose only job is processing tool results can skip thinking, and this holds at any effort level, the highest included.